**Q: My colleague says the replacement install sits idle as a standby until we delete the old one. We're changing the certificate option on a Claude Enterprise MCP tunnel. True?**

That's mistaken. Once the first install and the second install (the one with the new certificate option) are both connected, either of them can receive any request. The second install is not a standby, and the first one keeps receiving requests as long as it is connected. The overlap also affects capacity, because both installs count toward the tunnel limits. Add their tunnel clients (pods and hosts) together and keep the total across all installs at three or fewer, or one client can be refused.